Sensors in a commercial greenhouse were offline for four days, and the agent that writes irrigation advice every six hours was suspended for that time. Before resuming it, the developer starts building a filter to throw away the pile of stale catch-up reports that he expects.

He can drop the filter. The agent runs as a scheduled deployment in Claude Managed Agents (beta), where each firing of a cron schedule creates a session. Resuming uses UnpauseDeployment:

```
POST /v1/deployments/{deployment_id}/unpause
```

This operation does no backfill. Firings that fell inside the pause stay skipped, and the schedule picks up at the next occurrence.

If the growers want advice before that occurrence, the developer can trigger a manual run immediately with `POST /v1/deployments/{deployment_id}/run`. The Python and TypeScript SDK methods are `client.beta.deployments.unpause` and `client.beta.deployments.run`.